A systems integrator copies a role identifier from an old spreadsheet into a provisioning script for a client. The request comes back with HTTP status 404, and he wonders whether he has the wrong address or the wrong value.

If the Claude API response carries the Organization error code `rbac_role_not_found`, the trouble is the value. This error means that no RBAC Role with this ID was found. It uses HTTP status 404, and its `details` field holds an `RBACRoleNotFoundErrorDetails` object whose field reads:

```
error_code: "rbac_role_not_found"
```

Matching on that string lets his script report that the role ID from the spreadsheet matched no RBAC Role, which points him to the identifier as the thing to check.